Oskar turned on the Claude Code setting that has Claude start work immediately, expecting a quiet run while it updated dependencies for his weather dashboard. Claude did stop asking about minor choices, yet approval requests for tool calls kept appearing as often as before, and he suspects the switch failed.

It worked as designed. He selected the Proactive output style, a set of instructions that has Claude make reasonable assumptions instead of asking about routine decisions. Switching to Proactive doesn't change the permission mode. The permission mode still decides which tool calls run without asking, so permission prompts appear the same way they did before the switch.

Two separate controls are involved. The output style shapes how Claude handles routine decisions in the conversation, while the permission mode governs approvals. To change which tool calls need his approval, Oskar has to look at his permission mode.